The zoom-video-sdk-flutter skill in the partner-built Zoom plugin (anthropics/knowledge-work-plugins) carries a warning about versions of the Zoom Video SDK: "Feature support and enum names can drift by wrapper/native version." The wrapper is the Flutter layer and native refers to the underlying native SDK. Two of the skill's troubleshooting documents are related to this: `troubleshooting/version-drift.md`, titled Version Drift, and `troubleshooting/deprecated-and-contradictions.md`, titled Deprecated and Contradictions.